# Maintaining a Benchmark While Claude Models Retire

A benchmark that compares Claude models over several years has a problem ordinary applications do not: its older baselines eventually stop answering. Anthropic retires earlier models on a regular basis as safer and more capable ones arrive, and its current reason is to keep capacity available for new releases. Software built on Claude, evaluation harnesses included, may need an update now and then to keep running.

Anthropic names this cost openly. Among the downsides it lists, researchers lose access to models for ongoing and comparative studies, users attached to a specific model must migrate, and retirement raises safety- and model welfare-related risks. As mitigation it has committed to long-term preservation of model weights and to other measures, and it hopes past models can be publicly available again at some point. Once a model is retired, it is no longer available for use and requests to it fail.

A maintainer's first practical step is an inventory. On the Usage page of Claude Console (platform.claude.com/spending/api-usage), clicking **Export** produces a CSV broken down by API key and model. It reveals which harness keys still call deprecated models, meaning models that work for now but are no longer recommended and are headed for retirement. Those are the ones to handle first.

Anthropic's general advice carries over to benchmark work:

- Look at the deprecation documentation regularly.
- Try newer models well before the current one's retirement date.
- Point code at the recommended replacement as soon as possible.
- Ask the support team for help with migration or other questions.